**Q: My Python handler for `claude-fable-5-2` sees `stop_reason == "refusal"` and takes that to mean only the first model declined, so it waits for the fallback's answer. Is that logic right?**

No. With the Claude API's server-side refusal fallbacks (a beta, opt-in feature), the fallback model runs inside the same call, so no second answer is on its way. A final `stop_reason` of `"refusal"` tells you that the entire chain declined: `claude-fable-5-2` and every fallback model after it. Treat it as the outcome of the request and read `stop_details`.

```python
response = client.beta.messages.create(
    model="claude-fable-5-2",
    max_tokens=16000,
    betas=["server-side-fallback-2026-07-01"],
    fallbacks=[{"model": "claude-opus-4-8"}],
    messages=[{"role": "user", "content": "..."}],
)

if response.stop_reason == "refusal" and response.stop_details:
    print(f"Category: {response.stop_details.category}")
    print(f"Explanation: {response.stop_details.explanation}")
```

Here a refusal means `claude-opus-4-8` declined as well.